A graduate student in media studies is looking for an example of a consumer company in East Asia that built an entertainment product on a large language model. WRTN fits her search. It is a consumer AI aggregator, meaning a company that gathers AI services into one platform for everyday users, and it operates in South Korea and Japan.

WRTN uses Claude, Anthropic's model, to power natural character interactions and creative storytelling for millions of users across Asia. For her citation, she notes how Anthropic's customer case study classifies the company: the industry is entertainment, the company size is small, the location is Asia Pacific, and the product in use is the Claude Platform.